**Platform availability of OpenTelemetry tracing in the Anthropic SDK**

OpenTelemetry tracing with the Anthropic SDK, which can emit a span for each request and each tool use run by the tool runner, has stable status on all of these platforms:

- Claude API
- Amazon Bedrock
- Amazon Bedrock (bedrock-runtime)
- Claude Platform on AWS
- Claude Models on Google Cloud (Anthropic managed)
- Claude Models on Google Cloud (Google managed)
- Microsoft Foundry